# Worked example: which vault URLs match an MCP server in Claude Managed Agents?

An agent in Claude Managed Agents declares its MCP (Model Context Protocol) servers without any auth field:

```json
{
  "mcp_servers": [
    { "type": "url", "name": "linear", "url": "https://mcp.linear.app/mcp" }
  ],
  "tools": [
    { "type": "mcp_toolset", "mcp_server_name": "linear" }
  ]
}
```

The token lives in a vault, the platform's credential store, as an `mcp_oauth` or `static_bearer` credential. This is the only way to authenticate an MCP server. The link between the credential and the server is the credential's `mcp_server_url`: on connecting to a server at that URL, the agent gets the token injected automatically.

The comparison is normalized and is not byte-exact. The scheme and host are lowercased, and default ports and trailing slashes are stripped. Applied to the server above, candidate values come out as follows:

| Credential's `mcp_server_url` | Match? | Reason |
|---|---|---|
| `https://MCP.Linear.app/mcp` | Yes | The host is lowercased. |
| `https://mcp.linear.app:443/mcp` | Yes | The default HTTPS port is stripped. |
| `https://mcp.linear.app/mcp/` | Yes | The trailing slash is stripped. |
| `https://mcp.linear.app/other` | No | The path differs. |
| `https://linear.app/mcp` | No | The subdomain differs. |
| `https://mcp.linear.app:8443/mcp` | No | The port is not the default. |

With any of the last three values as the only credential, nothing matches, and the connection to Linear is attempted unauthenticated.

A matching URL settles only which credential is sent. The token also has to be the right kind: a hosted server such as `mcp.linear.app` typically wants an OAuth bearer token, not the native key used for the service's REST API.